**Q: One of my `denyRead` paths is on a network mount that died, and now srt hides far more than I listed. What's going on?**

On Linux, when Anthropic Sandbox Runtime (srt) cannot inspect a `denyRead` entry, because of a dead network mount or a parent made unsearchable, it hides the deepest directory above the entry that it can inspect. That stand-in hides more than you wrote: nothing beneath it is readable, including `allowRead` carve-outs named there, and a carve-out elsewhere that resolves beneath it is not restored either. The stand-in is never `/`. If `/` is the only inspectable directory left, the entry mounts nothing and the deny is not enforced; under `SRT_DEBUG`, the wrap logs which entry was affected and why.